**Q: Am I right that LetsFG includes budget airlines in its flight search, and not only the big carriers?**

Yes, that is what LetsFG says. With the LetsFG plugin from the Claude marketplace, you ask Claude for flights in plain words, and LetsFG runs the search. Its listing claims coverage of every airline in the world, with low-cost carriers explicitly included. The search also reaches beyond the airlines themselves: LetsFG says it checks the major booking sites and travel agencies too. The "every airline in the world" wording is LetsFG's own description of its coverage, and the listing does not name the individual carriers, sites or agencies.